**Native support for the Agent Skill format in Claude models**

The Agent Skill format and structure are handled natively by Claude models. An Agent Skill centers on a `SKILL.md` file, which has frontmatter followed by body content. When asked to create a Skill, Claude generates properly structured `SKILL.md` content with both parts appropriately filled in. The developer does not need a special system prompt for this, and does not need a "writing skills" skill, meaning a Skill that teaches Claude how to author other Skills.